The author of a text-adventure game wants Claude to avoid reprocessing the story so far, and has started writing bookkeeping code that keeps a marker on every old player move. That code is unnecessary with prompt caching in the Claude Messages API. The marker in question is `"cache_control": {"type": "ephemeral"}`, and in the multi-turn pattern it goes on the final block of the final message each turn. For a follow-up message, the system automatically finds the longest sequence of blocks that was cached before and uses it.

Blocks that carried `cache_control` on an earlier turn are sent again without the marker. A request arriving within 5 minutes still reads those blocks from the cache, and the read refreshes their lifetime. A player who keeps making moves less than 5 minutes apart therefore keeps the earlier story cached.